Devon is cooking for eleven people from a recipe written for four. He has been multiplying quantities on the back of an envelope and losing his place in a dense block of instructions.

Recipe cards in Claude solve both problems. With web search enabled, he asks for a recipe in Claude on the web or the desktop app, and Claude can display it as a formatted card that is easier to follow than plain paragraphs. Inside the card he can change the number of servings and switch the units of measurement. When he is ready to start, clicking "Get cooking" launches a step-by-step interface that walks him through the recipe.

The laptop has to come to the kitchen for this. Recipe cards appear on web and desktop only; on Claude for iOS and Android, the recipe arrives as text in the conversation.